**New to AWS here. Claude Desktop wants a "Mantle bearer token". Where do I get one, and what do I set up in AWS first?**

The Mantle bearer token is simply an Amazon Bedrock API key. To prepare AWS for Claude Desktop on 3P (third-party inference) with Amazon Bedrock Mantle:

1. Enable Claude models in your AWS account. The IAM Identity Center steps that belong to the standard Amazon Bedrock setup can be skipped.
2. Open the Amazon Bedrock console for that same account, go to **API keys**, and generate a key.

That key is the bearer token you give the app. Bedrock offers long-term and short-term keys, and the API keys page in the AWS documentation explains how to choose between them.